**`title` or `metadata` for tagging Managed Agents sessions by team and job?**

Use each for its own purpose; both are optional fields on session creation in Claude Managed Agents. `title` is a human-readable string that appears in logs and dashboards, so it suits a short description of the run. `metadata` is an object of key-value pairs that you define, with a maximum of 8 keys, which fits labels such as team and job. In TypeScript:

```ts
const session = await client.beta.sessions.create({
  agent: agent.id,
  environment_id: environmentId,
  title: "Nightly dependency review",
  metadata: { team: "platform", job: "nightly" },
});
```

Neither choice is final, since a session update can change `title` and `metadata` later.